**Worked example: order lookups at an online store**

*Situation.* Support staff at an online store use Claude in chat on their phones and want it to look up customer orders. The store's developers want Claude Code to look up the same orders, and they already have a command line tool (CLI) for the order system. What should the store build?

*Reasoning.* The existing CLI is tempting because it needs no new work, but a CLI works mainly in Claude Code, which leaves out the support staff. Direct API calls from an app built with the Claude API work only within that app, so they serve neither group where it works today. A hosted MCP (Model Context Protocol) server is the one route that works in chat, in Claude Code, and in apps built with the Claude API.

*Answer.* The store builds a remote MCP server, meaning one hosted on the internet. Chat users call for a remote server, and so does having more than one group of users, even though a CLI exists.

*Checks before building and launch.*

1. **Approval.** If the store is on Claude's Team or Enterprise plan, an Owner of the organization adds the server for everyone, and members can't use it in the Claude app until then. The store checks with an Owner before building.
2. **Reachability.** Chat connects from Anthropic's cloud rather than from the staff's own devices. The server must be open to the public internet on port 443, the standard HTTPS port. Placing it on a private network, behind a VPN, or behind a blocking firewall prevents the connection.
3. **Sign-in.** Without one, the server accepts requests from anyone with its URL. The store adds a sign-in before real users connect.